Five things need defining for a reusable UI element: its accessibility (ARIA, keyboard), its behavior (interactions, animations), its sizes (sm, md, lg), its states (default, hover, active, disabled, loading, error) and its variants (primary, secondary, ghost). An element with all of these defined is what the design-system skill calls a component. That skill is part of the Design plugin in Anthropic's knowledge-work-plugins repository.